**Q: Which tools does the Subtotal: For Shoppers plugin give Claude?**

Subtotal: For Shoppers, the Claude marketplace plugin that connects Claude to a shopper's purchase history from retail accounts linked through Subtotal, provides six tools:

- `disconnect_account`
- `disconnect_brand_access`
- `get_purchases`
- `link_retailer_account`
- `list_accounts`
- `list_retailers`

In ordinary use, the plugin lets a shopper link a retail account, ask about purchases, see linked accounts and the brands that receive purchases from each, stop a brand from receiving an account's purchases, and disconnect an account. The plugin's listing says that Claude asks for confirmation before stopping a brand or disconnecting an account, and that Claude can't place orders.